A developer connects an event-planning agent to a calendar MCP server, which answered with `401`. He has since obtained a valid credential and sent several more messages, but the calendar tools haven't returned.

A self-hosted Claude Managed Agents server retries most failed MCP connections on each turn, yet it never retries some of them. If the cause is corrected, a message has been sent and the tools are still missing, the next step is to start a new session.

A `401` adds one requirement: the new session must be given a vault that holds the MCP server's credential. The developer puts the calendar server's credential in a vault and gives that vault to the new session.